The author of a coding tool merges settings from two places: the user's own configuration and a file inside whichever repository the user has cloned. He is deciding which settings the repository's file may control when his tool sandboxes commands on macOS.

For Anthropic Sandbox Runtime (srt), the README gives embedders, meaning programs that use srt as a library, a direct rule about `allowAppleEvents`. That option lets a sandboxed command send Apple Events and launch other applications via `open`, and anything launched runs outside the sandbox's filesystem and network restrictions. The README says embedders should source it only from trusted user-level configuration and never from project-local files in a checked-out repository. Reading it from the repository would let an attacker-authored project elevate its own sandbox permissions, so his tool should take this value from the user's configuration alone.